`beta_agent_toolset_20260401()` supplies the built-in toolset that a Python `EnvironmentWorker` registers in a Claude Managed Agents (beta) self-hosted sandbox. Tools converted from a Model Context Protocol (MCP) server are registered next to it, so the worker serves both sets. The TypeScript name is `betaAgentToolset20260401()` and the Go name is `agenttoolset.BetaAgentToolset20260401()`. `EnvironmentWorker`, the class that serves the wrapped tools, ships only in the Python, TypeScript and Go SDKs.